A car-repair diagnosis app calls Claude through Amazon Bedrock. Its developer hears that some customers receive a record whenever an Anthropic employee views their content, and adds a task to build an importer for it.

The record she heard about is Access Transparency, which delivers `anthropic_access` events through the Compliance API. Amazon Bedrock is not covered. It is a partner-operated platform, as is Claude Models on Google Cloud (Google managed), and for both, customers refer to those platforms' own transparency controls. Microsoft Foundry would not help either, because Access Transparency is not available there.

She rewrites the task to review Bedrock's transparency controls. The similarly named offerings are worth telling apart: Claude Platform on AWS and Claude Models on Google Cloud (Anthropic managed) are covered surfaces for eligible customers, along with the Claude API and Claude Code using an API key.